Self-hosted sandboxes move one part of Claude Managed Agents onto your infrastructure: the execution of the agent's tool calls. Claude itself continues to run on Anthropic's side in that arrangement. Self-hosted Claude Managed Agents goes further and places the whole service on your infrastructure. With that option you are the host for four components: the API, the agent loop, the storage and the sandboxes.